**Q: My action in the email agent demo runs fine and returns a component, but nothing shows up on screen. I figured putting the .tsx file in the folder was enough. What am I missing?**

Creating the file isn't the last step, since the component also has to be registered. For a custom component that doesn't render in the email agent demo (anthropics/claude-agent-sdk-demos), check three things:

1. Whether the component is registered in `ComponentRegistry.ts`, in `client/components/custom/`.
2. Whether the browser console shows errors.
3. Whether the component ID matches between the action and the registry.

```typescript
// ComponentRegistry.ts
const componentRegistry = {
  'my_component': MyComponent,
};

// In the action's return value
components: [{
  instanceId: `comp_${Date.now()}`,
  componentId: 'my_component',
  stateId
}]
```

The `componentId` string must match the registry key.